**Worked example: reading one skill's history in the Compliance API feed**

Suppose an administrator pages through `GET /v1/compliance/activities` and finds three activities that share a `skill_id`. The skill does not work as a plugin.

**Record 1: `claude_skill_replaced`.** The skill was replaced. The `skill_version` on this record is the version that resulted, and it is not the one that came before. Had the skill worked as a plugin, the feed would show `claude_plugin_version_created` here instead.

**Record 2: `claude_skill_security_scan_completed` with `verdict` set to `"warn"`.** A security scan of the skill finished and produced a verdict. The administrator can count on two required fields, `scan_id` and `verdict`. Besides `"warn"`, the verdict can be `"fail"`, `"pass"`, `"unknown"` or `"unspecified"`. If both records carry `skill_version`, comparing them shows whether the scan covered the replacement version.

**Record 3: `claude_skill_deleted` with `versions_deleted` equal to 1240.** The field is set, so the request that deleted the skill also removed its versions. That is the cascading skill delete of the public API. The administrator should not search for 1240 separate version-deleted activities, because this single consolidated record stands in for them and can be reconciled against earlier version-created records.

The same record's `deleted_version_ids` cannot name all 1240 versions, since it lists the newest 1000 at most. With 1000 entries, the check is 1240 > 1000, so the list is truncated and the 240 oldest IDs are missing from it. The right total to report is 1240, because `versions_deleted` is the exact count. During reconciliation, an older version that is absent from the ID list may still have been removed by this deletion.